The `anthropic-user-profile-id` header names the end customer that a single Claude API request is made for. Its value is the `uprof_` ID of the customer's user profile, and it must accompany every call for that customer, because a request without a profile is attributed to no one. The SDKs and the CLI accept the ID through a `user_profile_id` argument, cased to suit each SDK. In Python, where `profile` is a previously created user profile:

```python
message = client.messages.create(
    model="claude-opus-5-6",
    max_tokens=16000,
    messages=[{"role": "user", "content": "Hello"}],
    user_profile_id=profile.id,
)
```

Amazon Bedrock takes a body field instead of this header.